**Using Claude for Outlook before the mailbox connects**

You do not have to wait for a working mailbox connection to start with the Claude for Outlook add-in. The trade-off is that three features stay switched off in the meantime: triage, search, and free/busy lookups. The setup-screen choice for this is "Continue without mailbox access". After bypassing "Connect your mailbox", the way back is at the message box, where a warning button shares a row with the + button and offers two actions, "Connect" and "Copy link".